An operations engineer named Lucía has a helper that issues AWS credentials with a short life. She hooked it up to Claude Code on Amazon Bedrock, and its JSON lists the keys and token without any end time. She wants Claude Code to stop reusing the credentials before they run out.

The answer is the optional `Expiration` field in the output of the `awsCredentialExport` command, the setting through which Claude Code reads printed credentials. When the command returns a valid ISO 8601 timestamp in that field, for example `"Expiration": "2026-01-01T00:00:00Z"`, Claude Code caches the credentials until five minutes before that moment. When the field is missing, the cache lasts one hour. Lucía's helper omits it, so her credentials are kept for an hour regardless of their real lifetime. Adding the true expiry time to the JSON ties the cache to that lifetime.